**Q: New to this. Which files do I attach so Claude can draft our trial protocol? Is the clinical data enough?**

Clinical data alone falls short. The required context for drafting a clinical trial protocol with Claude has three parts:

- your company's internal documents on the drug
- prior clinical data
- all preclinical data, including toxicology

Leave personal health information out of the files you attach. These attachments matter because most of a protocol comes from company documents and prior clinical data on the drug, and Claude drafts from them. Besides the data, add your protocol template as a Markdown (.md) file, along with the sample Clinical Trial Protocol skill and the Clinical Trials connector, which searches ClinicalTrials.gov.